To tell one diner's chat from another's in monitoring, the developer of a wine-pairing assistant rebuilds the whole Anthropic client from its constructor arguments for every incoming message, just to attach a chat label.

The Anthropic Python SDK offers a shorter path. The label is `conversation_id`, a key of the client's `open_telemetry` option, which holds its OpenTelemetry tracing settings. Because `with_options()` returns a copy of the client, the key can be set for a single request:

```python
message = client.with_options(
    open_telemetry={**client.open_telemetry, "conversation_id": "conv_42"}
).messages.create(
    model="claude-opus-5-6",
    max_tokens=1024,
    messages=[{"role": "user", "content": "What goes with grilled salmon?"}],
)
```

The ID lives on the copy, so the assistant can keep one base `client`. The `**client.open_telemetry` part is needed because `with_options()` replaces the entire option instead of merging, and a dict with only `conversation_id` would lose the other settings.